SEP-2577, a Model Context Protocol (MCP) proposal created 2026-04-14, set the earliest point at which Roots, Sampling and Logging could leave the specification. MCP versions released more than one year after the release of the deprecating version MAY remove the three features entirely. The keyword was MAY, so the proposal permitted removal after that point without requiring it. The deprecating release itself was planned for June 2026.